**Troubleshooting: unexpected nulls in seat and member updates from the Compliance API**

This entry covers `claude_organization_settings_updated` activities returned by `GET /v1/compliance/activities` in the Compliance API. Such an activity lists changed settings in an `updates` array, where each entry's `type` names the setting.

**Symptom: a bulk seat assignment shows no earlier tier.**
The entry's type is `members_bulk_seat_tier_assignment`, and `previous_value` holds nothing. This is expected. The update means that all organization members were assigned one seat tier. Members may have held differing tiers beforehand, so `previous_value` is not populated. Read the tier that everyone received from `current_value`, a string, and read the number of members whose tier changed from `member_count`. Both fields are optional and can be null.

**Symptom: a seat type shows a null quantity.**
The entry's type is `subscription_item_quotas`, which records a change to the organization's subscription seat quotas. Its `current_value` and `previous_value` are maps from seat type to quantity. A null quantity inside the map means that the item is unlimited or unmetered. A report that converts that null to zero misstates the quota. The map as a whole is also optional and nullable, so code needs one check for an absent map and another for a null quantity within a map.

**Symptom: a script expects a map for the members limit and receives a number.**
The members limit is a separate update type from seat quotas. An entry of type `members_limit` carries a plain number, or null, in each value field. The `current_value` field gives the limit immediately after the change, and `previous_value` gives it immediately before.